One `policy.yaml` shared by all sessions is as far as the anthropics/claude-quickstarts NVIDIA OpenShell demo goes on its own. Choosing a policy per Claude Managed Agents session means supplying a program that the per-work-item script `on-work.sh` consults four times over: at `admit`, at `policy <file>`, at `verify <file>` and at `start`. That program sees the IDs from the poller in its environment but not the environment key, which has been removed before any call. You register it by setting `ON_WORK_HOOK` prior to `./start.sh`.